# Briefing: Ownership and Support for the On-Call Kit

**Subject.** The On-Call Kit is Anthropic's repository `anthropics/oncall-kit`, a set of playbooks, templates and a guided setup for having Claude investigate alerts in an incident channel. This briefing covers who owns the code after adoption and what help to expect.

**Status.** The README labels the project "Reference code" and says: "Fork it and it becomes your team's code." Divergence is the expected outcome, because a fork changes as the team's playbooks grow.

**Scope.** The kit uses a CI/build-infrastructure on-call as its worked example, which is why it is written in CI terms. According to the README, nothing ties the kit to CI, so teams with other on-call duties can fork and adapt it as well.

**Tracking upstream.** The README singles out one file as worth an occasional diff against the upstream repository: `CLAUDE.md`, which holds the kit's safety rules. That file is also where the fixed division of labor is set out. Claude gathers evidence, proposes, verifies and communicates, while humans decide what to mitigate and when.

**Support.** The project is provided AS IS. Issues and pull requests on the repository are not monitored, and for that reason the README states that fixes for bugs and implementation of feature requests cannot be guaranteed. The repository also describes itself as not maintained and not accepting contributions.

**What this means for planning.** A team that adopts the kit should treat its fork as code it maintains, and should not count on an issue or pull request filed upstream being read.